A freelance developer is helping a gardening club digest its long planting guide. He has assembled a `messages` list that holds the base64-encoded PDF and a question, and now he needs the line that delivers both to Claude. In the Anthropic Python SDK, that line is a call to `client.messages.create`. The Claude Cookbook PDF notebook makes the Claude API request with three arguments:

```python
from anthropic import Anthropic

client = Anthropic()
MODEL_NAME = "claude-sonnet-5-5"

response = client.messages.create(model=MODEL_NAME, max_tokens=4096, messages=messages)
```

The `model` argument selects `claude-sonnet-5-5`, `max_tokens` is set to 4096, and `messages` contains one user message with the PDF document block followed by the text prompt. To show the club its answer, he reads the block in `response.content` whose `type` is `"text"`, because the response can start with a thinking block.